A developer building a study assistant for law students notices that every question about the same casebook PDF sends the whole document again. The app reads the PDF from disk and attaches its full content to each Claude API request, dozens of times in one study session.

The Claude Files API removes that repetition with a create-once, use-many-times approach. The app uploads the casebook a single time to Anthropic's secure storage and gets back a unique identifier, the `file_id`. Later Messages API requests carry that ID in place of the content. In the Python SDK, the one-time step looks like this:

```python
uploaded = client.files.upload(
    file=("casebook.pdf", open("/path/to/casebook.pdf", "rb"), "application/pdf"),
)
file_id = uploaded.id
```

The app stores `file_id` on its server and points each new question's request at it, so the PDF is not uploaded again.